**Evaluating a vendor on cost and risk together**

When the question about a vendor involves both what it costs and what risk it carries, Claude has a skill that addresses the two and finishes with a recommendation. The user gets a cost analysis, a risk assessment and a recommended course of action for that vendor. To get this evaluation, add the Operations plugin to Claude and use its `/vendor-review` skill.